**Decision guide: reading an error from the Claude API's organization Invites resource**

The Invites resource of the Claude API documents four error codes. All four come with HTTP status 400, so the status alone does not tell them apart. The `error_code` value does. The codes fall into two pairs: two concern the email address itself, and two concern its domain.

**Is the code `already_member`?** The email address already belongs to a user in the organization. The error message names that user, so the message identifies who holds the address.

**Is the code `invite_already_exists`?** A pending invite already exists for the address. Here the message names the invite, where the previous error named a user.

**Is the code `email_domain_not_allowed`?** The organization restricts invites to an allowed list of email domains. The error covers two cases: the list does not include the domain of the address, or the list is empty. Both possibilities are worth checking.

**Is the code `cannot_invite_emails_with_unverified_domains`?** The relevant set of domains is held one level up. The domain of the address is not one of the verified domains of the organization's parent organization.

In short, a user stands behind the first code, a pending invite behind the second, the organization's own allowed list behind the third, and the parent organization's verified domains behind the fourth.